**Q: My agent on the Claude API keeps filling its context on long jobs. I see compaction, tool-result clearing and a memory tool. Which one do I want?**

Look at what is actually growing, because each targets a different kind of growth. If a long dialogue is piling up (the agent's commentary, user follow-ups), use compaction, which summarizes the conversation and continues from the summary. If bulky tool results dominate and the agent could fetch them again, such as file reads or API responses, use tool-result clearing, which drops old results. If the problem is knowledge lost between sessions, use the memory tool, which lets the agent keep notes in external storage. As of March 2026, compaction and clearing require beta headers, while the memory tool needs none.